**Saw `cse_` on one session ID and `clls_` on another in Compliance API output. What's the difference?**

The prefix identifies the endpoint family in the Compliance API for Claude Enterprise organizations. The `product_surface` field then identifies the product.

- `clls_` marks a local session, one that ran on a user's machine. Its `product_surface` is `cowork`, `claude_code`, `claude_science`, `claude_in_chrome`, or a value starting with `office_agents`.
- `cse_` marks a remote (cloud) session. Its `product_surface` is `cowork_remote`, `claude_tag`, or `claude_projects`.

Cowork appears in both families, as `cowork` and `cowork_remote`. Treat `id` values as opaque strings in code, because the format might change without notice. Coverage is stable for Cowork, Claude Code, and Claude for Microsoft 365 sessions, and in beta for the other products.